**Q: My Claude Code reviewer subagent has a `memory` field. How do I get it to actually look at its notes, and to write new ones?**

Ask for both in your prompt. The `memory` frontmatter field gives a subagent a persistent directory that survives across conversations. To have the subagent use it, @-mention the subagent and tell it to consult its memory before starting work:

```text
@agent-code-reviewer Review this PR, and check your memory for patterns you've seen before.
```

For new notes, put the request in the prompt that starts the task:

```text
@agent-code-reviewer Review this PR, then save what you learned to your memory.
```

Both depend on auto memory being on. If you turned it off with `autoMemoryEnabled` or `CLAUDE_CODE_DISABLE_AUTO_MEMORY`, the subagent launches without its memory instructions or memory tool access.